An empty argument list is enough to service a claimed work item when your code runs in an `ant beta:worker poll --on-work` container for a self-hosted Claude Managed Agents environment. Each missing value has a fallback:

- Per-session secret: `ANTHROPIC_WORK_SECRET`.
- Key: the `environment_key` on the worker, and after that `ANTHROPIC_ENVIRONMENT_KEY`.
- IDs: `ANTHROPIC_WORK_ID`, `ANTHROPIC_ENVIRONMENT_ID` and `ANTHROPIC_SESSION_ID`.

The SDK method that resolves them this way, without polling, is `.handle_item()` on `EnvironmentWorker`.